# Questions and answers: `items.sources.reply_mode` in the Anthropic Terraform provider

**What does `items.sources.reply_mode` belong to?**
It is part of `anthropic_beta_claude_tag_slack_channels`, a data source in the public beta Anthropic Terraform provider that lists the Claude Tag channels of a Slack workspace. Each channel appears as an entry in `items`, and the entry's `sources` object says which settings level each setting's value comes from.

**What does it report?**
The object tells which level a channel's `reply_mode` value comes from. It is read-only, so it cannot be set in a configuration.

**Which levels can be found inside it?**
There are six nested attributes, the same set that `items.sources.model` has: `default`, `slack_default`, `slack_workspace`, `slack_channel`, `slack_parent_channel` and `slack_grid_channel`.

**Does every level come with an identifier?**
No. The schemas for `default` and `slack_default` are empty of attributes, for `reply_mode` and for `model` alike. Identifiers appear only in the workspace, channel, parent channel and grid channel levels.

**What does the workspace level contain?**
`slack_workspace` has exactly one field, a read-only string named `slack_workspace_id`. It holds the workspace's identifier, which starts with `slws_`. The level looks the same under `items.sources.instructions` and `items.sources.model`.

**Is that the value to pass as the data source's required `slack_workspace_id` argument?**
No, even though the names match. The required argument expects Slack's identifier for the workspace, as in the channel object's `slack.workspace_id`, which starts with `T` (for example `T0123ABCD`). It is not the workspace object's `id`. The field nested under `slack_workspace` carries the `slws_` identifier instead.